**Q: I've been using Anthropic's `<frontend_aesthetics>` system prompt snippet to improve the UIs Claude builds. Someone mentioned a complete skill for frontend design. Where does it live?**

The full skill definition is on GitHub, in the `anthropics/claude-code` repository. Its path inside the repository is:

```text
plugins/frontend-design/skills/frontend-design/SKILL.md
```

To open it directly, use https://github.com/anthropics/claude-code/blob/main/plugins/frontend-design/skills/frontend-design/SKILL.md. Anthropic's prompting best practices guide points to it as a further reference alongside the snippet you already use. For a detailed guide on the topic, there is also a blog post on improving frontend design through skills at https://www.claude.com/blog/improving-frontend-design-through-skills.